**Compacting a long conversation automatically at 150000 input tokens**

To have older context compacted automatically when a conversation grows large, a request to Claude's beta Messages API (`POST /v1/messages`) can carry a context management edit for that purpose. With no threshold specified, compaction starts at 150000 input tokens; a different point is chosen by adding an `input_tokens` trigger in the edit's `trigger` field. The edit goes in `context_management.edits`, and its type is `compact_20260112`. The entry below relies on the default threshold.

```json
{
  "context_management": {
    "edits": [{"type": "compact_20260112"}]
  }
}
```